**One regex for tool names and argument names?**

*Writing a lint step for our custom tool declarations. I planned a single pattern for every identifier. Good enough?*

Use two patterns, because Claude Managed Agents (beta) applies separate rules to the two kinds of names in a custom tool, a tool that your own code executes.

| Identifier | Characters | Length |
| --- | --- | --- |
| Tool `name` | Letters, digits, underscores, hyphens | 1–128 |
| Property name in `input_schema` | Letters, digits, underscores, dots, hyphens | 1–64 |

So `address.city` is a valid property name but an invalid tool name, while a 100-character identifier fits as a tool name and is too long for a property. Have the linter also check that tool names are unique within the agent, avoid the `mcp__` and `ant__` prefixes, and don't match built-in tools such as `bash`.